"Load my preferences" is a button that a travel-booking developer wants to show in the middle of a conversation. The plan is to start the agent session anonymously and plug in the traveller's saved seat and hotel preferences after login.

That order doesn't work in Claude Managed Agents (beta). The preferences belong in a memory store, which is workspace-scoped memory that persists across sessions, but a store can be attached only when the session is created. An existing session can't take one on later.

The fix is to identify the traveller first and then call `client.beta.sessions.create` (Python or TypeScript SDK) with the store in the `resources[]` array:

```json
"resources": [
  {"type": "memory_store", "memory_store_id": "..."}
]
```

If a conversation began before login, the app creates a new session with this entry. An archived store can't be attached to new sessions.